**Q: Someone told me you can make Magnific assets from inside Claude without opening the Magnific app. Is that real?**

It is. Magnific, the AI creative platform, exposed its tools as an MCP server, so anyone working in Claude can create Magnific assets without opening the app. Creators are connecting the Magnific MCP on their own, and some produce complete videos without leaving Claude. Francisco Castro, Magnific's VP of Engineering, described one test in which Claude Opus was asked to build a 3D scene with no text primitives available. In his words, "Opus decided on its own to generate ten textured 3D models and upload them through the MCP to compose the scene."